Fund-now, back-half and next-year were the three buckets one leadership team used to schedule its AI agent work, after scoring six root-cause problem clusters on impact and build complexity. Two of those clusters were talent performance & ramp speed and revenue leak & retention risk. The 30 to 40 agent opportunities sorted into them had been cut down from close to 100 candidates. "We started asking: what are the biggest business problems?" said Britt DeJohn, SVP of Operations. This investment-style stack-rank is how Impel, an automotive AI company profiled in an Anthropic case study, funds agents built on Claude.